**The Claude command setting in the JetBrains plugin**

**Claude command** is a general setting of the Claude Code JetBrains plugin, located under **Settings → Tools → Claude Code [Beta]**. It specifies a custom command for running Claude. Example values are `claude`, `/usr/local/bin/claude` and `npx @anthropic-ai/claude-code`. WSL users enter the following value, putting the name of their own WSL distribution in place of `Ubuntu`:

```text
wsl -d Ubuntu -- bash -lic "claude"
```